**Q: My integer parser crashed on `period_to_date_spend` with the value `"12050.5"`. Isn't it cents? Also, I sometimes see `"0"` for an active user.**

It is cents for USD, but not always whole cents. In the `spend_summary` of a spend limit increase request (Claude API, beta organization endpoints), `period_to_date_spend` is the member's spend so far in the current period, as a non-negative decimal string in the minor unit of `currency`. Metered usage is not rounded to whole cents, so the value may carry up to three decimal places. Parse it as a decimal: `"12050.5"` is 12,050.5 cents.

The `"0"` can be misleading, because the field reads `"0"` when the spend reading is temporarily unavailable. A zero doesn't prove that the member spent nothing.